**Q: After enabling idle release, my Claude Code self-hosted runner process exits on its own once the last session is gone. Is it crashing?**

That's a normal exit. When a runner started with `--release-idle-session-min` releases its last session, it begins a normal exit by design.

Your supervisor, meaning whatever manages the runner process, should restart it, and it should do so on a fresh filesystem. This matches the hardening guidance for self-hosted environments (public beta on Team and Enterprise plans): run each runner in a fresh container or VM that's destroyed when the process exits, don't reuse a filesystem between restarts except in the deliberate pre-warmed checkout setup, and never reuse one across owners.